While drafting a handout for his pottery studio's open day, Kenji has chosen his accent colors but still needs a calm color for the page itself and a dark one for the words. He is using the Golden Hour theme from the theme-factory skill in Anthropic's anthropics/skills GitHub repository, and two of its four colors are assigned to exactly these jobs.

Warm Beige, `#d4b896`, is the theme's color for neutral backgrounds. Chocolate Brown, `#4a403a`, is meant for dark text and anchors. The other two Golden Hour colors, Mustard Yellow and Terracotta, are listed as the primary accent and the secondary color, so they are not the ones assigned to backgrounds or text.

Kenji fills the handout's background with `#d4b896` and sets his paragraphs in `#4a403a`, matching the roles given in `golden-hour.md`.